**Q: I assumed there's no control over which model does web searches in Claude Code. Is that still right?**

No, that changed with Claude Code 2.1.349 (December 16, 2026). The release added an environment variable, `CLAUDE_CODE_WEB_SEARCH_MODEL`, for choosing that model. The variable covers two jobs: the model you choose runs the web searches, and it also summarizes the results. To use it, set `CLAUDE_CODE_WEB_SEARCH_MODEL` to the model you want for search work. Because the variable arrived in 2.1.349, confirm with `claude --version` that your installation is on that release or a later one.